# Worked example: bar prep with the Law Student Plugin

The Law Student Plugin, found in Anthropic's claude-for-legal GitHub repository, serves students from 1L (first year) through bar prep and describes its stance as "learning mode, not answer mode." Its range runs from Socratic drilling, case briefing, outline building and cold-call prep to flashcards, IRAC essay grading, writing feedback and exam forecasts built on past professor exams. This example follows a student at the bar prep end of that range who is working on evidence.

She begins with a plan:

```
/law-student:study-plan
```

The skill lays out a long-term schedule in phases, with subjects organized by where she is weak. Its daily schedule adapts to her session history.

Next she asks for practice questions:

```
/law-student:bar-prep-questions evidence
```

The questions can be MBE (Multistate Bar Examination) or essay. The skill is jurisdiction-aware, handling UBE (Uniform Bar Examination), NextGen and state-specific exams, and it flags the majority/UBE rule against the rule in her state.

For memorization she turns to flashcards:

```
/law-student:flashcards evidence
```

This skill either generates cards or drills them. It uses Leitner-style buckets, which group cards by how well they are known, and keeps markdown per subject. It also offers a `--session <n>` mode.

She ends the day with a focused run of fifteen questions, using the form `/law-student:session <subject> <n>`:

```
/law-student:session evidence 15
```

The session writes its results back into her study plan, adding to the history that the adaptive daily schedule draws on.